Web search was scheduled to be added to custom roles in Claude Enterprise organizations on January 15, 2027, Anthropic announced in the Claude changelog on December 16, 2026. The addition covers custom roles that can use chat. Organizations with HIPAA or CMEK, along with those on K-12 programs, aren't affected. With web search, Claude can search the web and read linked pages.